A "batch request," in the rate limits of Claude's Message Batches API, is one part of a Message Batch and not the batch as a whole. A single Message Batch can contain thousands of batch requests, and every one counts toward the limit on how many can be in the processing queue at the same time. Each batch request remains in that queue until the model has successfully processed it.